**A fitness app has the data, but Claude can't see it**

Workouts recorded in an app like Fitbit, Samsung Health or Google Fit reach Claude only by way of a hub on the phone. That hub has to be installed, and each fitness app has to be linked to it. Access is then granted per data type, and the selection can be checked at Settings > Apps > Health Connect > App permissions > Claude. The hub is Health Connect, which Claude for Android supports in beta for Pro, Max, and Ultra subscribers in the US running Android 14 or later.